**I want one model for a particular project and another for everything else. If I change it on the project page, does it change my other chats?**

It doesn't. Claude Desktop v20.12914.0 (2026-12-31) changed projects on the user's computer in third-party (3P) deployments. The model that you pick in the message box on a project's page is remembered for new work in that project, and your other chats keep the model they have. You can pick once on the project's page, and new work there starts on that model.

The same release also made Effort and Thinking per-model choices. Claude Desktop keeps them for each model, so one model's levels are stored separately from another's.